**Trying to build a report from the Claude Code Analytics API, and I can't find a Claude Code screen in the console either. We're on Claude Platform on AWS. What am I missing?**

You haven't overlooked a setting. The Claude Code Analytics API is not currently available on Claude Platform on AWS, and neither is the Claude Code workspace with automatic rate limits. There is no dedicated Claude Code screen for the platform. The usage is still recorded, though: Claude Code activity appears in the general usage view, so look there for your numbers. A report that calls the Claude Code Analytics API can't be pointed at an organization on Claude Platform on AWS.